An engineer on a terminal-based operations assistant dispatches tools with his own code and has chosen not to use the Python SDK's tool runner (`client.beta.messages.tool_runner`). He still wants Claude's words to print token by token between tool calls.

That combination is what the manual streaming tool loop on the Claude API is for. A `while True` loop makes one request per turn, reads the events, and fetches the assembled message before leaving the `with` block:

```python
while True:
    with client.messages.stream(
        model="claude-opus-5-6",
        max_tokens=64000,
        tools=tools,
        messages=messages,
    ) as stream:
        for event in stream:
            if event.type == "text":
                print(event.text, end="", flush=True)
        response = stream.get_final_message()
    if response.stop_reason != "tool_use":
        break  # simplified; handle each stop reason separately
    # validate and run tools, then append both turns to messages
```

`get_final_message()` supplies the text, tool inputs and usage already assembled, so he need not rebuild them from events. The pattern is meant only for apps that skip the tool runner and need per-token streaming with tools.